**Q: Inherited a Python service that reaches Claude through Okta. Which environment variable feeds which credential argument?**

In Anthropic's Python example for Workload Identity Federation (WIF) with Okta, four variables map onto arguments of `WorkloadIdentityCredentials`:

```python
WorkloadIdentityCredentials(
    identity_token_provider=fetch_okta_token,
    federation_rule_id=os.environ["ANTHROPIC_FEDERATION_RULE_ID"],
    organization_id=os.environ["ANTHROPIC_ORGANIZATION_ID"],
    service_account_id=os.environ["ANTHROPIC_SERVICE_ACCOUNT_ID"],
    workspace_id=os.environ.get("ANTHROPIC_WORKSPACE_ID"),
)
```

Note that `ANTHROPIC_WORKSPACE_ID` is read with `os.environ.get`, while the other three use bracket lookup.

A fifth variable, `OKTA_ISSUER`, is not an argument of that class. It is used inside `fetch_okta_token`, the function that requests the Okta JWT, as the base of the token URL:

```python
f"{os.environ['OKTA_ISSUER']}/v1/token"
```

If your service follows that pattern, `OKTA_ISSUER` holds the custom authorization server's issuer URL, in the form `https://<your-domain>.okta.com/oauth2/<auth-server-id>`.